**`agent_id`, `limit` and `.data` in a Python session listing**

`client.beta.sessions.list` in the Python SDK accepts `agent_id` to list the sessions of one Claude Managed Agents (beta) agent and `limit` to set the page size. The result is a page object, and its `.data` attribute holds the sessions on that page, each with an `id` and a `status`.

```python
page = client.beta.sessions.list(limit=1, agent_id=agent.id)
for listed_session in page.data:
    print(f"{listed_session.id}: {listed_session.status}")
```

For forward-only traversal, the page object is also directly iterable.